**Choosing between options by looking and adjusting**

Picking an animation's easing curve, duration, and delay can be done by moving sliders, with no need to put each value into words. Deciding among layouts, copy, API shapes, or implementation plans can be done by viewing the variants together. Claude Code handles both needs with an artifact, an interactive page on claude.ai (Pro, Max, Ultra, Team, and Enterprise plans) that can also carry toggles or input fields. This prompt requests a comparison:

```text
Make an artifact with four distinctly different layouts for the settings panel. Vary density and grouping, and lay them out as a grid with a one-line tradeoff under each.
```